**`retry-after` and exponential backoff between attempts (Anthropic Python SDK)**

`retry-after` is the response header that tells the Anthropic Python SDK how long to wait before its next attempt, and the SDK waits as long as the header says. Otherwise it uses a short exponential backoff. These pauses fall between the attempts of a retried request. By default there are at most three attempts: the original try and up to two retries.